**Q: I'd like a friendlier name than the model ID for my Foundry deployment. If I regret it later, can I rename it? Anything in my Python code affected?**

Choose carefully, because a Claude deployment name in Microsoft Foundry can't be changed after creation. It defaults to the model ID, such as `claude-opus-5-6`, and you may customize it when you create the deployment. Your code is affected: the deployment name is the value that goes in the `model` parameter, so a custom name takes the place of the model ID. With Anthropic's Python SDK:

```python
import os
from anthropic import AnthropicFoundry

client = AnthropicFoundry(
    api_key=os.environ.get("ANTHROPIC_FOUNDRY_API_KEY"),
    resource="example-resource",
)

message = client.messages.create(
    model="my-claude-deployment",  # deployment name, not the model ID
    max_tokens=1024,
    messages=[{"role": "user", "content": "Hello!"}],
)
```